**Scrubbing every message by hand**

Before pasting anything into an AI chat, retired teacher Gordon rewrites it to strip out every personal detail. The routine is slow, and he keeps it up because he assumes that once something is typed, he has no say over what happens next.

The Claude Academy tutorial "What does AI know about me?" addresses that assumption. It follows shared information through the four places it can end up and makes the point that, at each point along that path, there is usually a setting that puts the user in control. The word "usually" matters: a setting is typical at each stage, not promised at every one. Gordon can watch the 5-minute video at academy.claude.com/tutorials/what-does-ai-know-about-me to learn the path, then look for the matching setting at each stage in the product that he uses.